To get Terraform to install the plugin that manages Claude Platform resources, name its source in `main.tf` and then run `terraform init`, which fetches it from the Terraform Registry. The declaration sits under `required_providers`:

```hcl
terraform {
  required_providers {
    anthropic = {
      source = "anthropics/anthropic"
    }
  }
}
```

The entry named `anthropic`, with source `anthropics/anthropic`, refers to the Anthropic Terraform provider, currently in beta.